The Interactive Brokers (IBKR) integration for Claude, which connects a user's IBKR account so that the portfolio can be managed through natural language, provides ten tools. Its Claude marketplace listing names them as follows:

- `get_account_balances`
- `get_account_positions`
- `get_account_summary`
- `get_order_instructions`
- `get_orders`
- `get_portfolio_allocation`
- `get_price_history`
- `get_price_snapshot`
- `get_trades`
- `search_contracts`